**Q: For an eval where an agent fixes bugs, how much should the prompt give away? I've been pasting in the failing test name.**

Preferably only the symptom. Anthropic's eval-audit-and-sweep skill, from the "Picking the Right Model" workshop, covers this in its audit checklist under "Agentic tasks: symptom, not investigation." For tasks where an agent must diagnose or fix something, the check looks at how much of the investigation the prompt hands over. A task description that already contains the log line, the failing test name or the relevant file measures whether the model can read a hint, not whether it can find one. The checklist prefers giving the agent only what a user would plausibly report and letting it fetch the rest.